**"No eval cases found"**

"No eval cases found" is the message from Claude Code's `claude plugin eval` when it has nothing to run. A case is a prompt plus one or more pass/fail graders, defined by a `<case>/prompt.md` or `<case>/case.yaml` file. The message has two causes: neither file exists anywhere beneath the eval directory in effect, or the `--case` and `--tag` filters selected no case. Run the command from the plugin root, or create a suite with the init command:

```bash
claude plugin eval init
```